**Not running a custom tool call that already has a result (Managed Agents, Rust)**

Event order in a Claude Managed Agents stream (beta) doesn't guarantee that a custom tool call precedes its result. A client that executed every call it saw could therefore run one the server has already answered. Rust code prevents this with a `HashSet` of finished IDs, here `closed`, and a guard arm placed ahead of the normal `AgentCustomToolUse` arm. The set is filled from `custom_tool_use_id` on each `UserCustomToolResult`, which also clears the ID from `approved`, the pending allowed calls.

```rust
use anthropic::types::beta::sessions::events::BetaManagedAgentsStreamSessionEvents as Event;

match event {
    Event::UserCustomToolResult(result) => {
        approved.remove(&result.custom_tool_use_id); // don't run it
        closed.insert(result.custom_tool_use_id);
    }
    Event::AgentCustomToolUse(call) if closed.contains(&call.id) => {}
    Event::AgentCustomToolUse(call) => { /* handle by evaluated_permission */ }
    _ => {}
}
```